**Q: One of our engineers got promoted and needs different permissions in our Claude workspace. Can I change that through the API, or is there no call for it?**

Yes, the Claude API has a call for this. Update Workspace Member is a beta organization endpoint that changes the workspace role a User holds in a Workspace. You identify the Workspace and the User by their IDs in the URL path and put the new role in the `workspace_role` field of the JSON body. For your engineer, that could mean moving from `"workspace_user"` to `"workspace_developer"` or `"workspace_admin"`. The call is a POST to `/v1/organizations/workspaces/{workspace_id}/members/{user_id}`, and it returns a `BetaWorkspaceMember` object. The endpoint is in beta.